**Lab exercise: observe and steer Claude's tool calls**

*Setup.* Give one of Claude's latest models a file-reading tool, a search tool and a bash tool, and log which calls arrive together. "Parallel" here means that Claude issues several tool calls at once.

*Step 1: no instruction.* Ask Claude to compare three configuration files and research a library they mention. These models run independent calls in parallel unprompted, so expect several files read at once, which builds context faster, and multiple speculative searches.

*Step 2: push parallelism up.* The unprompted success rate is already high, and a prompt can raise it to about 100 percent. Add a `<use_parallel_tool_calls>` block that makes these points:

- Make all independent calls in parallel and maximize this for speed and efficiency, for example 3 simultaneous calls for 3 files.
- Go sequentially when an earlier call supplies values, such as parameters, for a later one.
- Never use placeholders or guess missing parameters.

With Claude Fable 5.1 in a long agent loop, send this instruction as a turn-scoped system message after each round of tool results.

*Step 3: pull it down.* Remove that block and request three heavy builds. Claude may run the bash commands in parallel, which can even bottleneck system performance. Add this line and repeat:

```text
Execute operations sequentially with brief pauses between each step to ensure stability.
```

*Step 4: shape the gap between calls.* With thinking on, Claude can reason between tool calls, which is called interleaved thinking, and prompts steer it. Add the following and rerun step 1:

```text
After receiving tool results, carefully reflect on their quality and determine optimal
next steps before proceeding. Use your thinking to plan and iterate based on this new
information, and then take the best next action.
```